# Reference: log records from Claude for M365 under a managed settings document

This reference applies when the custom OpenTelemetry collector for Claude for Excel, PowerPoint, Word, or Outlook is delivered by an administrator-managed settings document, as with Claude for Government. The add-in sends these records to `{your_url}/v1/logs`, where `{your_url}` is the collector's address.

| Record | Trigger |
| - | - |
| `office_agent.user_prompt` | A prompt, once its turn ends |
| `office_agent.api_request` | A model call completes |
| `office_agent.api_error` | A model call is refused, fails, is cut off, or is stopped by the user |
| `office_agent.assistant_response` | A completed model call has text in its reply and the Claude's responses category is selected |
| `office_agent.tool_result` | A tool call is recorded as an `agent.tool_execution` span, with traces on or off |

**Fields.** All records other than `office_agent.assistant_response` carry `event.name`, `duration_ms`, and the attributes of the span they report, minus tool output and reply text. The response record carries `event.name`, `response`, `response_chars`, `model`, `request_id`, and the same surface, session, member, and organization attributes as its model call. With that category selected, the reply is also stored as `response` on the model call's span.

**Content limits.** Only the content categories that the administrator selected are included. Spans are sent only while the administrator has traces turned on. Tool inputs require the tool inputs category. Tool outputs require the tool outputs category and traces on.

**Calls with no record.** The add-in makes auxiliary model calls for itself, and these yield no log record. Examples are context compaction (the `agent.compaction` span), the short progress headline shown while Claude works, and connection checks.